**The `environment_id` path parameter of Archive Environment (Claude API, beta)**

`environment_id` is the only path parameter of the Claude API's beta Archive Environment endpoint. It is a string, for example `env_011CZkZ9X2dpNyB7HsEFoRfW`, and it tells the API which environment to archive. The value fills the placeholder in `POST /v1/environments/{environment_id}/archive`. Anthropic's example requests for this endpoint carry no request body, so in them the ID in the URL is the sole indication of the target environment.